A stream of `event: message` events holding SDK messages, terminated by `event: done`, is what a caller gets back from the Python Claude Agent SDK agent hosted on Modal in the Claude Cookbook recipe "Hosting your agent". The request posts a JSON prompt along with a bearer token:

```bash
curl -N -s -X POST "$MODAL_URL/sessions/demo-1/messages" \
  -H "Authorization: Bearer $MODAL_TOKEN" \
  -H 'Content-Type: application/json' \
  -d '{"prompt":"Give me a one-sentence summary of the Claude Agent SDK."}'
```

The values for `MODAL_URL` and `MODAL_TOKEN` come from the output of the deploy command, `python hosting/modal/modal_app.py`, which also prints the sandbox ID.